Every service account in a Claude Platform organization can use the Default Workspace, and so can every user whose organization role allows API access. This access comes in addition to any other workspace they have been added to. Since Files API uploads are accessible to any API key with access to their workspace, the Default Workspace is the wrong place for files that must stay separate. Such files go in a workspace of their own, reached only with keys scoped to it.